**Detaching a workspace from a federation rule in Go**

Two IDs appear in the path DELETE /v1/organizations/federation_rules/{federation_rule_id}/workspaces/{workspace_id}, but the Go call has one positional string, and it must be the workspace ID. That differs from the `List` and `Add` methods for a rule's workspaces, where the string is the federation rule ID. Alongside the workspace ID, the Anthropic Go SDK expects an `anthropic.BetaOrganizationFederationRuleWorkspaceRemoveParams`, and it hands back an `*anthropic.BetaOrganizationFederationRuleWorkspaceRemoveResponse`. The beta method is `client.Beta.Organization.Federation.Rules.Workspaces.Remove`.

```go
// Add takes the federation rule ID.
ws, err := client.Beta.Organization.Federation.Rules.Workspaces.Add(ctx, federationRuleID, addParams)

// Remove takes the workspace ID.
resp, err := client.Beta.Organization.Federation.Rules.Workspaces.Remove(ctx, workspaceID, removeParams)
```